Ten minutes before a planning call, a department manager needs to know where his projects and support requests stand, and he doesn't want to click through screens to find out. His company uses the Epiq Access platform, and the Epiq Access plugin on the Claude marketplace addresses this need. According to its listing, the plugin enhances decision-making by connecting to project and support request metrics from Epiq Access. The listing also says that users can identify data quickly by asking natural language questions, meaning ordinary sentences, without navigating the platform. In practice, the manager types questions like the listing's own examples: "Show my team's work requests" or "Do I have any open tickets?" The question replaces the search through the platform, which is where the listing locates the gain in speed.